A consultant's week is scattered across formats. Monday is a video call on one client's preferred service, Tuesday a different one, Wednesday a quick audio chat with colleagues, and Thursday a sit-down in a conference room. He needs one tool that can follow him through all of them. According to Anthropic's case study, Circleback, a meeting intelligence platform built on Claude, extends its functionality across all major meeting platforms, including Zoom, Google Meet and Slack huddles. It also covers in-person meetings, which are captured via mobile apps. That functionality includes meeting processing, agentic search across meeting history, and custom automations such as CRM updates.